**Q: Odd one: the browser shows the confirmation page as if sign-in worked, yet the Claude Desktop logs have `AADSTS7000218`. We're on 3P with Microsoft Foundry. What's wrong?**

The redirect URI is registered under the wrong platform. When `AADSTS7000218` appears in the application logs after the browser has shown the confirmation page, the URI sits under the **Web** platform of your Entra ID app registration. Open the registration under **App registrations** in the Microsoft Entra admin center and move the URI under **Mobile and desktop applications**. For the browser flow, that URI is `http://127.0.0.1/callback`. The same code in the broker flow is covered by the OS identity broker troubleshooting instead.